To learn when her lead agent brought in another helper, the developer of a wedding-vendor research app polled the list of helpers every few seconds and compared results. She also couldn't tell which newcomers belonged to a larger automated batch.

The session stream of a Claude Managed Agents (beta) multiagent session announces this directly. Each agent runs in a thread, its own context-isolated event stream, and `session.thread_created` signals that a new one was created. Its payload includes:

- `session_thread_id`, the new thread's id
- `agent_name`, the agent running in it
- `workflow_run_id`, which holds the run's id when the thread belongs to a dynamic workflow run and is `null` otherwise

She can drop the polling, add an entry whenever the event arrives, and group entries by `workflow_run_id`. A `null` value means the thread was not created for a workflow run.